**Q: I saw something called a "limit reset" mentioned for Claude. What is that?**

A limit reset is an offer that Anthropic gives occasionally to eligible Claude plans. When you use it, some of your usage is restored, and which usage comes back depends on the kind of reset you were given. There are three kinds: a five-hour reset, a weekly reset, and a Fable limit reset. The five-hour kind refills the five-hour session limit, the weekly kind refills the weekly usage limit, and the Fable kind returns weekly usage spent on Fable models and also refills the five-hour limit on accounts that have one. Check which type is shown on your offer before using it, because using a reset can't be undone.